Credential precedence in the Anthropic SDK and the `ant` CLI favors the API key. If a shell has values for both `ANTHROPIC_API_KEY` and `ANTHROPIC_AUTH_TOKEN`, requests go out with the key and the bearer token is not used. For Admin API work that depends on an `org:admin` OAuth token, clear the key in that shell:

```bash
unset ANTHROPIC_API_KEY
```